**Q: Our Google Cloud connection in Claude Tag's federated agent access fails, and Cloud Audit Logs show nothing. That proves Anthropic never issued a token, right?**

It doesn't. Two entries matter in Cloud Audit Logs: the Security Token Service API entry covers the token exchange, and, if you named a service account, the IAM Service Account Credentials API entry covers the impersonation. Both are Data Access audit logs, which Google keeps off by default, so confirm that they're turned on.

Even then, Google doesn't log every refused exchange, and a missing entry doesn't mean that the token wasn't issued. When the logs give no reason, check the attribute condition, then the issuer, attribute mapping and audience, then the service account grant.